**When Anthropic's check of a bucket or key fails**

A failed check during Enterprise Frontier Safeguards (EFS, beta) setup on Google Cloud calls for two actions: fix the problem named in the response and save the data controls (the bucket and key settings) again. Anthropic's check typically runs about half an hour, and the goal is the status `active` on each bucket and key. To see where things stand, pass the number of the project that calls Claude to the Python SDK's `data_controls.retrieve`:

```python
client = anthropic.Anthropic()
project_number = "123456789012"
print(client.beta.organization.providers.google.projects.data_controls.retrieve(project_number))
```